**I assumed Claude Code sends headers like `x-claude-code-request-class` on every request, but they never show up at our proxy. Did something break?**

Nothing is broken. `x-claude-code-request-class` and `x-claude-code-compaction` are examples of gateway hint headers, and Claude Code sends them by default when it talks directly to the Anthropic API. To get them on a custom proxy, or on a third-party provider such as Amazon Bedrock or Claude Platform on AWS, set `CLAUDE_CODE_GATEWAY_HINT_HEADERS` to `1`:

```bash
export CLAUDE_CODE_GATEWAY_HINT_HEADERS=1
claude
```

A value of `0` does the opposite: the headers stop on all connections, and that includes direct connections to the Anthropic API. Check your version first, since the variable needs Claude Code v2.1.273 or later.